**Tool description: content and length**

A tool description is the text in a tool definition that helps Claude understand when to use the tool. For Claude on Amazon Bedrock, a good one covers three things: what the tool does, when to use it, and what it returns. The length to aim for is 3-4 sentences. This target applies to the description of the tool as a whole, which sits next to the tool's name.